A load test with a friendly library consortium stops on the 19th of the month. The consortium is trying an unreleased catalog-summary app, has plenty of credit, and finds that it can't lift the app's spending ceiling past $50 USD.

The app charges the consortium's Claude organization for Claude API requests through linked billing (Claude Platform OAuth, beta). A customer sets a spend cap for an app on its page under Linked platforms in the Claude Console, and while the app isn't live, that cap can't go above $50 USD. A 402 `linked_organization_spend_limit_reached` refusal at $50 USD then lasts until the next month begins (UTC).

To continue at its own cost, the developer can resend requests as the app's operator service account with `bill_to: "self"` in `billing_policy`, unless Anthropic has limited their organization to billing customers.